**`forceLoginMethod: "gateway"` and `forceLoginGatewayUrl` in user settings**

`forceLoginMethod: "gateway"` and `forceLoginGatewayUrl` are Claude Code settings that make the `/login` command open on a given Claude apps gateway. Claude Code 2.1.295 (October 8, 2026) added support for placing them in a user's own settings. This support has a condition: it applies on machines that have no managed settings.

```
forceLoginMethod: "gateway"
```